**Enabling `async_tools` at session creation**

`async_tools` is set when you create a Claude Managed Agents session, using this value:

```json
"async_tools": {"type": "enabled"}
```

It switches on async tools, which launched in beta for Managed Agents on December 9, 2026. With them, the agent goes on working and can reply to your messages while its tool calls are in progress. Enabling the setting alters how your client answers tool calls, so review that part of your client before turning it on.